The Anthropic Rust SDK supports Amazon Bedrock through its `bedrock` feature, and it is installed together with `tokio`:

```bash
cargo add anthropic --features bedrock
cargo add tokio --features macros,rt-multi-thread
```

No version of the Rust SDK predates API version `2026-10-21`. Claude models numbered 4.6 or lower don't support that version on Bedrock, so calling them requires setting the client's `anthropic-version` header to `bedrock-2023-05-31`.